**Claude Tag scope: the three standard levels**

"Claude Tag scope" is the term for a level at which settings exist. From nearest to broadest, the levels are:

1. The channel
2. Its workspace
3. The organization's Slack defaults

An organization owner changes the third level in claude.ai, mostly on the Slack page; the Claude Tag API (beta, Claude Enterprise only) doesn't change it. One more level is possible for a code channel or for a channel shared across an Enterprise Grid.